**Overriding project and workspace in each SDK language**

The beta SDK clients for Claude Models on Google Cloud (Anthropic managed), the Anthropic-operated Claude API reached through a Google Cloud project, accept the project ID and workspace ID from either the environment or code. When both supply a value, the one passed at construction is used. This helps when a shell holds one project and a given program must use another.

| Language | Project | Workspace | Set on |
|---|---|---|---|
| Python, Ruby | `project` | `workspace_id` | the constructor |
| TypeScript, PHP | `project` | `workspaceId` | the constructor |
| Go | `Project` | `WorkspaceID` | the constructor's config |
| Java | `.project()` | `.workspaceId()` | `GoogleCloudBackend.builder().fromEnv()` |
| C# | `Project` | `WorkspaceId` | `GoogleCloudClientOptions` |
| Rust | `.project()` | `.workspace_id()` | `google_cloud::ClientBuilder::from_env()` |

Capitalization differs in a way that is easy to miss: Go ends the name with `ID`, while C# ends it with `Id`.

Leaving the project out of the code hands the decision to a fallback chain. `ANTHROPIC_GOOGLE_CLOUD_PROJECT` is consulted first and `GOOGLE_CLOUD_PROJECT` second. Failing both, the project comes from Application Default Credentials, the source of the client's Google token, provided the credential type includes one.

The workspace value has its own variable, `ANTHROPIC_GOOGLE_CLOUD_WORKSPACE_ID`. A valid ID carries the prefix `wrkspc_`. To look it up, open the Claude Console and go to Settings > Workspaces. Developers who lack Console access have to request the ID from someone who has it.